An MCP task, a long job that a Model Context Protocol server runs itself, can originate from only two places in Claude Code outside the cloud. The first is the main conversation. The second is a non-fork subagent that the main conversation started, and it qualifies only in an interactive terminal session that fetches feature flags, on Claude Code v2.1.331 or later. For a subagent's call there is one more limit: the server can't be one that is defined in the subagent's own file.